**Timeline: How One Lead's Score Moves with Time**

Two clocks run in the HubSpot scoring model of the lead-triage skill, part of Anthropic's Small Business plugin. Lead age, read from `createdate`, feeds the urgency dimension (0–25 points). Time since last activity, read from `notes_last_updated`, sets a recency penalty that is subtracted from the lead's composite score. One hypothetical lead shows both clocks at work.

**Day 0.** The lead is created and an activity is logged. Being under 7 days old earns +5 urgency, while activity less than 24 hours ago costs −25.

**Day 2.** Age still earns +5. The last activity now falls in the band of 1–3 days ago, so the penalty shrinks to −10.

**Day 5.** With nothing new logged, the activity is 4–7 days old and the penalty is −5.

**Day 9.** The lead has entered the 7–21 day range, which the skill calls the prime follow-up window, worth +10. Its last activity is more than 7 days old, so nothing is subtracted.

**Day 20.** A note saved back on day 0 says "budget approved." That phrase, like "urgent," "ASAP" and "deadline," is worth +15 urgency on any run, but only if the note bodies are fetched and read. A nonzero `num_notes` value shows that a note exists and cannot trigger the points. With the note read, urgency is 15 + 10 = 25, the top of the range.

**Day 61.** Past 60 days of age, the lead takes −5 in urgency.